**Q: Reviewing a teammate's pull request that turns on web access for our self-hosted Claude Managed Agents server. The diff is two lines of YAML. Is that really enough?**

It is, if the settings file gains this block:

```yaml
web_tools:
  enabled: true
```

That is the minimal configuration for making `web_search` and `web_fetch` available, and someone still has to apply the change afterward. In your review, confirm that your inference provider supports the web tools you need and that any model gateway forwards both tool definitions unchanged to a provider that runs them.

Small as the diff is, it changes where session text can go. Search queries and fetched URLs can carry text from a session to the search service that your inference provider uses and to the sites that agents read.